Knowing that Claude Opus 5.6 adds 285 system prompt tokens for tool use under `tool_choice` `auto` or `none` is not enough to predict the overhead of a Claude API request. That per-model figure excludes everything the conversation itself carries about tools. The names, descriptions and schemas sent in `tools` take tokens. So does each call Claude issues, a `tool_use` content block, which appears in responses and also in requests. The output that an application sends back in a request, a `tool_result` content block, is the third contributor.